Decision first, tool second is the sequence for a custom tool call that needs approval in Claude Managed Agents (beta). Such a call is an `agent.custom_tool_use` event whose `evaluated_permission` is `ask`. A denial produces one event from your client. An approval produces two, with the tool's execution between them. The Python below uses your own `call_tool` function and an `allowed` boolean from the approver. It sends `user.tool_confirmation` and, for approved calls only, `user.custom_tool_result`.

```python
decision = {
    "type": "user.tool_confirmation",
    "tool_use_id": event.id,
    "result": "allow" if allowed else "deny",
}
client.beta.sessions.events.send(session_id, events=[decision])

if allowed:
    result = call_tool(event.name, event.input)
    output = {
        "type": "user.custom_tool_result",
        "custom_tool_use_id": event.id,
        "content": [{"type": "text", "text": result}],
    }
    client.beta.sessions.events.send(session_id, events=[output])
```